**`owner` versus `primary_owner`, and the rest**

*Just inherited our Claude Enterprise admin work. The Admin API member list shows several people as `owner` and one as `primary_owner`, plus some other labels. What do they all mean?*

Those labels are organization roles, and every member has exactly one of five:

- `user` is a standard member.
- `managed` is a member whose permissions come from the custom roles attached to their groups.
- `membership_admin` can manage the organization's members.
- `owner` is an organization owner.
- `primary_owner` is the organization's primary owner, and there is exactly one.

A single `primary_owner` in your list is therefore expected. The Admin API can assign only `user` and `managed`; the other three are set in claude.ai organization settings.